At month end, a junior accountant spots a missing adjustment while asking Claude about a client's journals. He wonders whether he can tell Claude to post the entry and send off the return while he is there.

Through the Dext connector for Claude, he cannot. According to its marketplace listing, every tool in the connector is read-only. It reads from Dext, the bookkeeping automation platform, and from the firm's connected accounting software. It does not create, edit or delete records, it does not post journals, and it does not file returns. He can use it to look at journals, wages journals, invoices or a VAT return summary and confirm what is missing. Posting the adjustment and filing the return have to happen outside the connector.